**Getting asked again when a tool changes**

A server can quietly change its tool names and descriptions after you approved it, a move known as a rug pull, and neither a one-time consent dialog nor package pinning catches it. What helps is a client that remembers the definitions from your first approval and prompts you anew when they differ. Clients that do this are said to pin tool definitions. Only some clients offer it, as the Model Context Protocol (MCP) leaves it optional, so favor one that re-prompts on changes.